An IT technician at a regional bakery chain has a habit that works for most broken software: remove it completely, then put it back fresh. When Claude stops reacting to mentions in every channel and DM of the company's Slack workspace, his first instinct is to do the same with the Claude app.

For Claude Tag, the Slack integration where people mention `@Claude`, that order of steps is harmful. Uninstalling the Claude app deletes the workspace's Claude data. Workspace-wide silence with no change on the Claude side points to Slack having revoked the app's authorization, and the authorization comes back when the app is reinstalled over the existing install. So the technician leaves the current app in place. Signed in as a Slack workspace admin, he opens Claude for Slack at https://claude.com/claude-for-slack, selects **Add to Slack**, and approves the consent screen.